A medical writer reviewing a machine-written trial summary worries that a response rate could have come from memory, or that a reference could have been reworded along the way. The Clinical Trial Forecast skill in the anthropics/life-sciences GitHub repository addresses both in its `trial_checklist_condense` prompt, which has Claude condense one trial's item-level analysis into an analysis document and a card. The instruction reads: "Do not invent facts beyond those files; keep citations exactly as written there."

"Those files" are the item JSONs under `analyses/{{nct}}/items/`, one per answered item, and the registry summary in `trials/{{nct}}.json`, where `{{nct}}` is the trial's NCT id. To check a summary, the writer can look for each number in those files and compare each citation with the wording found there, which it is supposed to match exactly.